**A valid path that still fails a Claude Code plugin install**

Printing one absolute path doesn't guarantee that a tool-generated plugin installs or updates. Claude Code rejects a directory over 256 MiB or over 20,000 entries in copy mode, where it copies the files into the plugin cache. On Windows, a UNC network path is rejected. So is the session's own starting directory or any parent of it, and so is a directory lacking top-level plugin content like `hooks/`, `agents/`, `commands/`, `skills/`, or `.claude-plugin/`. These checks apply to the directory printed by a `command` plugin source in `marketplace.json`.